A news-summarizing service runs on Claude Opus 4.8, and its team spent weeks tuning how hard the model thinks. The upgrade ticket for Claude Fable 5.2 lists two items: handle the changes specific to Claude Opus 4.8, and keep the tuned setting.

Both items need correcting. Moving Messages API code from Claude Opus 4.8 also requires the Claude Opus 5 to Claude Fable 5.2 migration steps, with `claude-opus-4-8` as the model ID replaced by `claude-fable-5-2`. Those steps apply because the two Opus models share traits: both accept `thinking: {type: "disabled"}`, forced tool choice and the `computer_20251124` tool. Where the instructions differ, the Claude Opus 4.8 guidance wins.

The tuned setting is `effort`, which controls how deeply Claude Fable 5.2 thinks. A value tuned for Claude Opus 4.8 shouldn't be carried over. The team should run a fresh effort sweep, comparing effort levels on its own evals.